The `supplier-quote-request` skill in Claude for Manufacturing lists the phrases it is meant to respond to. They are "source this part," "send an RFQ to suppliers," "we need an alternate supplier," "get quotes on this," "who else can make this?", "chase the suppliers," "compare these bids," and "we're going with this supplier." RFQ stands for request for quote.